**If I put a model in a link for my coworker's Claude app, will it overwrite their default model? I don't want to mess with their settings.**

Their default stays as it was. The `model` parameter of a `https://claude.ai/code/new` link takes a model ID, and the Claude Code session started from the link runs on that model:

```text
https://claude.ai/code/new?model=claude-sonnet-5-5
```

Your coworker needs the Claude app for iOS version 1.261109 or later, or for Android version 1.261118 or later. The app ignores `model` if they can't pick it in their model picker, if their organization sets the model, or if it supports Auto mode while their default doesn't. Some Android accounts also ignore linked models lacking Auto mode support, and the browser fallback ignores `model` entirely.